A content editor's tooling needs three things for one help article: read it, correct an outdated paragraph, and remove it once the product it describes is retired. In the Zoom Virtual Agent API's Knowledge Management group, as inventoried by the Zoom plugin for Claude, all three act on a single path that names both the knowledge base and the article:

```
GET    /km/kbs/{kbId}/articles/{articleId}   # GetArticle
PUT    /km/kbs/{kbId}/articles/{articleId}   # UpdateArticle
DELETE /km/kbs/{kbId}/articles/{articleId}   # DeleteArticle
```

GET retrieves the article, PUT updates it, and DELETE deletes it. The words after each path are the operation IDs. The developer building the tool fills in `{kbId}` and `{articleId}`, prefixes the base URL `https://api.zoom.us/v2`, and picks the method that matches the editor's action.